Chen Wei supports a Rust customer-service integration. When a Claude API call fails, the logged line says too little, so he wrote a helper that adds the kind of error and its specifics to the message.

Version 0.2.0 of the Anthropic SDK for Rust, released on 2026-12-16, changed the client so that the text of an API error shows the error type and details. His helper may now repeat what the error already says.

That release brought two more things for his error handling. It added the error codes `organization_mcp_servers_disabled` and `organization_media_urls_disabled`, which he can give their own branches where he handles error codes. It also added `downcast_ref` to `ConfigError`, which is worth knowing when he revisits the code that deals with that error type. All three changes arrived in 0.2.0 of the Rust SDK.